A staffing lead at a consulting firm is putting together a team for a client's AI rollout. She needs project leads, engineers and architects, and she wants to know whether each of them can earn a recognized credential or whether only architects can. As of July 23, 2026, all three groups can. On that date Anthropic announced that it was expanding the Claude Certification Program with three new role-based certifications: Claude Certified Associate: Foundations, Claude Certified Developer: Foundations and Claude Certified Architect: Professional. They joined the existing Claude Certified Architect: Foundations, which brought the program to four credentials. Anthropic designed the set to span the full team a customer needs to deploy AI, so she can match each person to the credential for their role.